**Q: "Offered page" in Claude for Manufacturing: meaning?**

An offered page is a command-center page that a skill produces as an artifact in the conversation and leaves for the user to place. Claude for Manufacturing uses it for the Sales and Supply Chain pages. It also uses it for Operations or Quality whenever their live dashboard could not be published in that run. The user opens it, reads it, and saves or forwards it. It is written as a replacement for the last one, with the same sections in the same order, so a person can put it where the previous version lived and see what changed at a glance. The plugin does not put it there itself.